Suppose Claude is midway through a long turn in a Claude Code terminal session and you want it working at a different effort level. Waiting is one option: the turn can complete at the previous level, and your following message uses the new one. The faster option is queuing a short message, for instance `keep going`, with `Enter`; it doesn't interrupt the turn and reaches Claude after the running tool calls complete, or no later than the turn's end. Either route assumes `/effort` has already confirmed the level.